**When Claude Code won't open in the desktop app**

Restarting the app after completing an online sign-in resolves one common blocker: a request to sign in online. Subscribing to a paid plan resolves another, the request to upgrade. A third possibility is a 403 error, and the remedy there is authentication troubleshooting. All three can appear at the same moment in setup, right after you click the **Code** tab of the Claude desktop app to reach Claude Code.